Four questions come first when Claude adapts a lesson for different proficiency levels: which subject it covers, which curriculum it comes from, whether the Learning Commons Knowledge Graph connector is available, and which state the teacher is in. Claude is instructed to work through them silently, ahead of all other steps. Together they form the routing stage, Step 0, of `k12-lesson-differentiation`, a skill in Anthropic's GitHub repository anthropics/k12-teacher-skills.